**How to report a review plainly: routing first, then tone**

These steps describe part of what Claude does under the `stakeholder-summary` skill, which belongs to the commercial-legal plugin in Anthropic's claude-for-legal repository and condenses a finished contract review for a reader outside legal.

1. **Check what was really routed.** An escalation is a finding sent to an approver. Claude opens the review folder, or the matter folder, and looks for files matching `escalation-*.md` that the `escalation-flagger` skill produced after the review was written. Because every draft names one approver, the number of drafts gives the routed count, M.

2. **Treat an empty folder as information.** When the review named N approvers and no drafts are present, M is 0. Claude lists all N approvers as unrouted in the summary's reconciliation block, and that list is itself the finding.

3. **Choose the voice.** The skill says that what stakeholders remember about legal comes down to whether it blocked them and whether it made sense. Claude writes the way a lawyer would explain the contract to a smart colleague over coffee. The register of a memo to file is the one to avoid.

4. **Let a clean result be short.** Where the honest summary is "this is fine, sign it," Claude says exactly that. The skill's instruction is: "Don't pad a clean review into three paragraphs to look thorough."